Two sets of counters for one tutoring service

An online tutoring company runs its homework helper on Claude Managed Agents, which is in beta (header `managed-agents-2026-04-01`). The backend team wrote a throttle with one counter per server, and that counter treats starting a session and listing sessions as the same kind of request.

That design misses how the limits are drawn. Managed Agents endpoints are rate-limited for each organization, so a per-server counter cannot see the total that matters. The limits are also split by operation. Create endpoints, such as those for agents, sessions, and environments, allow 300 requests per minute. Read endpoints, such as retrieve, list, and stream, allow 1,200 requests per minute.

The team should keep two counters, one for creates and one for reads, and share both across all of the servers that call on behalf of the organization.